Two separate `attachments` arrays exist in the claude-api skill's eval format for a Claude-powered app. The first sits on a case's row in `results.jsonl` and lists input artifacts, meaning files the case consumes, such as a source PDF. The second sits on a turn of the case's trace (the recorded conversation) and lists output artifacts, such as an HTML file the model generated, on the exact turn that produced them.

On the row:

```json
"attachments": [{"kind":"pdf","ref":"baseline/inputs/case_3.pdf","alt":"source doc"}]
```

On the turn:

```json
{"role":"assistant","content":"...","attachments":[{"kind":"html","ref":"baseline/out/case_3.html"}]}
```